An archivist's contractor is saving video from oral history interviews held over Zoom. Frames reach her Linux program, but each one is an opaque object, and she needs its size and its pixel data before she can write anything to disk.

The Zoom Video SDK delivers each raw frame as a `YUVRawDataI420`, a YUV420 frame passed to the `onRawDataFrameReceived` callback. The Zoom plugin's Video SDK Linux guide in Anthropic's knowledge-work-plugins repository reads it with five getters:

```cpp
int width = data->GetStreamWidth();
int height = data->GetStreamHeight();
char* yBuffer = data->GetYBuffer();
char* uBuffer = data->GetUBuffer();
char* vBuffer = data->GetVBuffer();
```

The first two give the frame's dimensions as integers. The last three return the Y, U and V buffers, each as a `char*`, which are the data she processes.